The `ads-cross-channel-scorecard` skill comes with Ads Reporting & Optimization, a plugin by Automations.app in the Claude marketplace. It is for use when building a cross-channel scorecard is the primary task. Its instruction to Claude names two inputs: "Use deduplicated comparable spend plus source-labeled outcomes." The skill is one of the plugin's 18 read-only skills.